**How do I tell Claude about a function in my app, including which arguments are mandatory and which accept only certain values?**

Describe it as a user-defined tool. The Claude API needs a `name`, a `description` and an `input_schema` written in JSON Schema:

```json
{
  "name": "get_weather",
  "description": "Get current weather for a location",
  "input_schema": {
    "type": "object",
    "properties": {
      "location": {
        "type": "string",
        "description": "City and state, e.g., San Francisco, CA"
      },
      "unit": {
        "type": "string",
        "enum": ["celsius", "fahrenheit"],
        "description": "Temperature unit"
      }
    },
    "required": ["location"]
  }
}
```

Mandatory arguments go in `required`, which here holds only `location`. The `unit` string is left out of that list, so it is optional, and its `enum` limits it to `celsius` or `fahrenheit`.